Take a Security posture activity from the Anthropic Compliance API whose `created_at` reads `2026-11-12T15:04:32.517208Z`. Expressed in milliseconds since the Unix epoch, with the fraction truncated, it is `1794495872517`, and that whole number goes in `time` on the Open Cybersecurity Schema Framework (OCSF) 1.6.0 event. The RFC 3339 string is also preserved exactly as received, in `metadata.original_time`. When you stored the activity is a separate value, `stored_at`, which no activity field supplies. Record it in milliseconds since the Unix epoch under `metadata.logged_time`.